Mechanics using a car repair assistant ask about a fault code, spend twenty minutes under the hood, and then type a follow-up. The developer is about to write error handling for conversations that the server has dropped in the meantime.

With message threads, a Messages API beta, the server-held conversation expires 5 minutes after its last request, and continuing it then returns a 404 with `thread_not_found`. The Anthropic SDK thread helper, `client.beta.messages.thread(...)` in Python `anthropic` 2.2.0 or later, already handles the recovery. It holds the whole conversation in memory and replays it one time when it receives any of three errors:

- `thread_not_found`
- `thread_already_continued`
- `thread_continue_in_flight`

Other failures remain the application's job. The helper doesn't retry a dropped stream, and by default `thread_fingerprint_mismatch` and `thread_unsupported_request` reach the calling code.